**What Claude in Microsoft Foundry is**

Claude in Microsoft Foundry is a way to reach Anthropic's Claude models through Azure-native endpoints and Azure-native authentication. An application can call it with one of Anthropic's client SDKs or send HTTP requests directly. Features such as the 1M-token context window are available on this platform as well.

The commercial relationship runs through Azure. Customers pay for Claude usage in the Azure Marketplace, the billing unit is the Claude Consumption Unit, and spending is managed within the customer's Azure subscription.

Responsibility for data involves Anthropic too. Anthropic acts as an independent processor for Microsoft. Anyone who uses Claude through Foundry is subject to Anthropic's data use terms, published at https://www.anthropic.com/legal, and Anthropic provides its safety and data commitments.

Every Claude deployment in Foundry is served by an Anthropic-operated service. The customer selects where that service runs at the time the deployment is configured. "Hosted on Azure" means that inference takes place on Azure infrastructure, and "Hosted on Anthropic" means that it takes place on Anthropic infrastructure. The word "Azure" in the first name therefore describes the location of inference and does not change who operates the service.

Getting started takes three things. You need an active Azure subscription, access to the Foundry portal at https://ai.azure.com/, and an Azure role-based access control (RBAC) role on the Foundry resource, which is the object that holds your security and billing configuration. **Foundry User** and **Cognitive Services User** are examples of suitable roles.